Every Friday, an office manager named Lena copies figures out of Claude's replies and pastes them into documents in her team's reports folder by hand. She also keeps a sticky note reminding her to repeat the routine next week.

In Claude Desktop on a third-party platform (3P) with Unified Claude on, a task suits this work. A task is a conversation in the **Claude** tab in which Claude has more tools than it has in a chat. Two examples cover Lena's needs: Claude can create and change files in folders that she attaches, and it can create scheduled tasks.

Each message sent from the home screen starts a task in current versions, so she attaches the reports folder, describes the documents she wants updated, and asks Claude to create a scheduled task for the job.